# Comparison sheet: what your starting model changes about a Claude Sonnet 5.6 migration

Two groups of Messages API behavior differ by the model you are leaving. *Progress updates* are notes that the model writes between tool calls. The *prefix check* is the API's test, on Claude Sonnet 5.6, that nothing before a returned thinking block has changed.

| Starting model | Progress updates today | Requests with edited history today | When to change system prompt or tools |
| --- | --- | --- | --- |
| Claude Sonnet 5.5 | Shown with `between_tools` | Might be accepted | In new conversations |
| Claude Haiku 5.5 | In `text` blocks | Might be accepted | In new conversations |
| Claude Sonnet 5 | In `text` blocks | No check runs | As you switch |
| Claude Sonnet 4.6, Sonnet 4.5, Sonnet 4, Haiku 4.5 | In `text` blocks | No check runs | As you switch |

**Updates.** On Claude Sonnet 5.6, an update longer than a sentence or two arrives in a `thinking` block, so a text-only interface loses it. Interfaces built on `between_tools` stop showing updates too. Setting thinking `display` to `"updates"` returns only a summary of each update and needs the `thinking-display-updates-2026-08-18` beta header. The value `"summarized"` adds reasoning summaries to the updates and matches the default on the models in the last row.

**Top two rows.** The check also covers thinking blocks produced by Claude Sonnet 5.5 and Haiku 5.5. A running conversation that needs an edit, or already contains one, should finish on its current model or have its failing blocks dropped.

**Bottom two rows.** One exception applies: when a conversation already holds blocks from a model with preserved thinking, drop the failing blocks as well.